Six miles of toxic lead cable came out of Lake Tahoe after a community group persuaded AT&T to remove it, Anthropic reports. To make its case and show that the community was ready, the group had Claude work through decades of technical documents and regulatory requirements. That group was the Tahoe Lead Removal Project, a small organization in North America and the subject of a Claude Enterprise case study in Anthropic's "Beneficial Deployments" category.